### Reading `event.evaluated_permission` before touching a custom tool

`evaluated_permission` arrives on each `agent.custom_tool_use` event, the Claude Managed Agents event that reports a call to a tool your own code implements. The field dictates the reply. With `"allow"`, the client executes the tool and returns a result. With `"ask"`, the client sends a `user.tool_confirmation`, and it executes the tool and returns a result only when the call was approved. For a denied call the client does nothing, since the server supplies the answer. In Python, permission policies on custom tools first appeared in `anthropic` 2.19.0.